A developer at a tutoring marketplace wants a background job to register each new school with Anthropic at signup, and she assumes that she needs the most powerful key in the company. On Claude Platform, the record she wants is a user profile, which lets Anthropic tell one end customer's API traffic apart from the rest. Creating one doesn't require an Admin API key.

The job needs an access token for the organization with the `workspace:developer` scope, and its credential needs a sufficient role. A background job that runs as a service account can hold the developer or admin role, in either the organization or the workspace. If she uses a credential of her own, the rule for people applies: developer, admin, owner, or primary owner, held in the organization. The same roles cover managing user profiles after creation.